The parser in a veterinary clinic's appointment app keeps crashing. The app asks Claude to turn pet owners' notes into data and puts "reply in JSON only" in the prompt, and the developer has been adding string cleanup code around every reply to make it load.

Structured outputs on Claude Platform replace that workaround. The developer writes a JSON schema, which is a formal description of the fields and types that the reply should have, and sends it along with the request. Claude's response then follows that schema. The shape of the answer is declared in the request itself, where the parsing code can count on it.

The feature is stable. In the Python SDK, the shape can be written as a Pydantic model and passed as `output_format` to `client.messages.parse()`, with a supported model such as `claude-opus-5-6`.